An engineering manager at a payments company has to recommend a model for automated support and wants to see how another financial firm made the same choice. Anthropic's customer story about bunq, the European neobank, gives one example. bunq ran extensive A/B testing, meaning side-by-side comparisons of models, and chose Claude because the tests showed it consistently excelled at the complex planning that bunq's support scenarios demand. The story says Claude was better at reasoning through multi-step problems while holding the precision that bunq's agentic workflows need, workflows in which the AI plans and carries out several steps on its own. bunq's Machine Learning Engineering Lead summed up the result this way: "When we benchmarked the best models, Claude came out on top." The manager can report this as bunq's own benchmark outcome, reached on bunq's support scenarios.